**My teammate says Managed Agents on Amazon Bedrock covers every model that the Messages API does for effort, plus a few extras. Is it really a strict superset?**

Not quite, because one model breaks the pattern. Claude Mythos 5 is listed for effort, the control over how many tokens Claude spends responding, on Bedrock's Messages API but is missing from Bedrock's Managed Agents list.

The gap in the other direction is larger. Seven models are listed for Managed Agents on Amazon Bedrock and not for the Messages API there: Claude Fable 5.2, Claude Mythos 5.2, Claude Opus 5.6, Claude Opus 4.6, Claude Opus 4.5, Claude Sonnet 5.6 and Claude Sonnet 4.6. Check both the model and the API before moving a workload from one to the other.